Picture a chat of 40 turns in which your code deletes the first 30 and resends the last 10 exactly as they were. On a Claude model with preserved thinking, the thinking blocks in those 10 surviving turns no longer pass, even though you edited none of them. They came after messages that are now missing from the request. Swapping the 30 turns for a summary you wrote has the same effect. The Claude API test that fails here is called the prefix check, and failing it can produce a 400 error.